A password once slipped into a commit at the logistics firm where Ingrid reviews code. Now she is setting up automated security reviews of pull requests and wonders whether a prompt built around the OWASP Top 10 categories is all that Claude should be asked to look for.

The security review example in the Claude Code Action solutions guide goes further. After its OWASP Top 10 list, the prompt has a second block with five more checks:

```
## Additional Security Checks
- Hardcoded secrets or credentials
- Insecure cryptographic practices
- Unsafe deserialization
- Server-Side Request Forgery (SSRF)
- Race conditions or TOCTOU issues
```

The first item matches Ingrid's worry about credentials written into code. The others ask Claude to look at cryptography, deserialization, server-side request forgery, and race conditions or TOCTOU issues. She keeps both blocks in the `prompt` input of `anthropics/claude-code-action@v1`, as the example does.